Elyse Hovanesian, Product Lead for AI in Support at Lyft, singled out Claude's personality when describing Lyft's AI support assistant. "Claude's personality is really what stuck out to me," she said, adding that "It felt organic." By her account, Lyft's customers conversed more and opened up about the issues they were having, and this enabled Lyft to solve those issues better.